**Pairing session: a first streamed tool request to Claude Opus 5**

Noor and Teo are writing this with the Anthropic Python SDK:

```python
client = anthropic.Anthropic()

tools = [{
    "name": "get_weather",
    "description": "Get the current weather in a given location",
    "input_schema": {
        "type": "object",
        "properties": {"location": {
            "type": "string",
            "description": "The city and state, e.g. San Francisco, CA",
        }},
        "required": ["location"],
    },
}]

with client.messages.stream(
    model="claude-opus-5",
    max_tokens=1024,
    tools=tools,
    tool_choice={"type": "any"},
    messages=[{"role": "user", "content": "What is the weather like in San Francisco?"}],
) as stream:
    for text in stream.text_stream:
        print(text, end="", flush=True)
```

**Teo:** Do tools need a different method?

**Noor:** No. `client.messages.stream()` takes `tools` and `tool_choice` beside the usual arguments. The tool is a dictionary with `name`, `description` and `input_schema`.

**Teo:** The sample response has the sentence "Okay, let's check the weather for San Francisco, CA:". Where is the call?

**Noor:** In the same message, but in another content block. The sentence is block 0 and streams as `text_delta` events, with a `ping` among them. The `tool_use` block is block 1.

**Teo:** So I could read the location from one of its events?

**Noor:** Not from a single one. The arguments arrive as `partial_json` strings in `input_json_delta` events, and no fragment is valid JSON by itself. In that response the first is empty, and "Francisco" is split into ` Francisc` and `o,`. All six together make `{"location": "San Francisco, CA"}`.

**Teo:** Then I collect them and parse at the end of the block.

**Noor:** Yes, or use the SDK's streaming helpers, which in Python expose the parsed `input` as it streams.